Priya runs IT for a logistics company whose Slack workspace gains new channels every week. She keeps a spreadsheet of where Claude should and shouldn't be, and she adjusts channels one at a time. The company names channels consistently, so she would rather decide by name.

Claude Tag, which puts Claude in Slack, offers **Channel name rules** for this. They steer where Claude works by channel name instead of channel by channel. Priya opens **Claude's access > Channels** in the Claude Tag admin settings and chooses either the **Slack** page or a workspace's page. On the **Advanced** tab, the **Channels** group holds a **Blocked channel patterns** list and an **Auto-join channels** table. The list names channels Claude stays out of, except in some Enterprise Grid setups. The table names public channels Claude joins when they are created or renamed.